**A failed build, without the copy and paste**

Every time her React build breaks, Priya scrolls through VS Code's integrated terminal, copies the error, and pastes it into the chat. The Claude Code VS Code extension makes that step unnecessary from extension version 2.1.339 onward. In its chat panel, Claude can look up what she ran in the integrated terminal and which files she has open. She can type "why did my build fail?" in the prompt box and leave the output where it is.

Terminal output can include secrets or the contents of files that she keeps from Claude. The extension masks likely secrets in the output that Claude looks up, but the masking can miss some. On an extension version older than 2.1.339 the lookup isn't available, so Priya should check her version first.